A startup founder, Ben, knows each employee's salary but not what each person really costs once benefits and bonuses are counted. His rates sit on a separate tab, and bonuses differ by seniority.

Claude for Excel, a spreadsheet sidebar available on all paid plans, can build that column. Claude Academy's HR headcount planning tutorial demonstrated it with this prompt:

```
Add a column that calculates the fully-loaded cost per employee using the rates on the Assumptions tab.
```

In that tutorial, Claude wrote real formulas instead of static values. They pulled benefit rates from the Assumptions tab and applied a different bonus percentage for each job level: 10% for ICs, 15% for managers and 20% for directors. Those percentages belong to the tutorial's example. Ben can adapt the prompt by naming the tab that holds his own rates.